Meeting prep, follow-ups, CRM updates and compliance checks are the four tasks for which Anthropic supplies advisory firms with ready-made workflows. CRM here means a customer relationship management system. The workflows come in an offering that links Claude to the tools the firm is already running on, and its name is Claude for Financial Advisors.